**Can a tool-generated file disappear without its chat being deleted?**

*I always figured they lived and died together, so a 404 from the Compliance API on a file in an active chat confused me.*

It can. Generated files are usually deleted along with the chat they were created in, but that is not the only way they go. When a generated file returns 404 and its chat is not deleted, fetch the chat with Get chat messages and compare your ID with the entries in the `generated_files` array on those messages. If the file is no longer listed there, it might have been deleted on its own. Treat that as a possible explanation, since the missing entry does not prove it.